**Decision Guide: Problems With the Text-to-SQL Promptfoo Evaluation**

The Text-to-SQL with Claude cookbook in Anthropic's claude-cookbooks repository includes an evaluation suite that runs on Promptfoo, an evaluation tool. Its evaluation README anticipates several situations, and each calls for a different response.

**If the error "python: command not found" appears.** By default, promptfoo runs `python` in the shell, and this message appears when no python binary is present. The README advises making sure that `python` points to the appropriate executable.

**If a different Python should be used.** The `PROMPTFOO_PYTHON` environment variable overrides the Python binary. It accepts two kinds of value. One is a path, such as `/path/to/python3.11`. The other is just the name of an executable found in the PATH, such as `python3.11`.

**If rate limits are a concern.** A rate limit caps how much an API can be used in a given period. The README warns that running the full suite may require higher than normal rate limits, and it suggests considering a run of only a subset of the tests in promptfoo.

**If some tests fail.** Failures are expected on an unmodified suite. The authors write that "Not every test will pass out of the box" and explain that they designed the evaluation to be moderately challenging. A run with some failing tests therefore matches what the README describes.